**What's "fallback credit"? A teammate mentioned it and I nodded along.**

It's a refund tied to retries after a refusal. Claude Fable 5.2 runs safety classifiers, and a declined request can be retried on another model, which is called fallback. Switching models carries a prompt-cache cost, and fallback credit refunds that cost.

Don't confuse it with the charge for the refusal itself. Whether a Claude Fable 5.2 refusal that arrives before any output is billed depends on its refusal category, and it counts against your rate limits either way. Fallback credit addresses the prompt-cache cost of moving the request to the other model.